Interleaved thinking on Claude Platform changes where Claude's thinking appears in a turn that uses tools. It is not what enables a sequence of tool calls: Claude can chain tool calls with or without it. Take an agent that fetches a product record and then a supplier record. It can make both calls either way, and interleaved thinking adds the possibility of reasoning about the product record before the supplier call.